An agent asked to investigate five unrelated topics can assign each one to a duplicate of itself and merge what the duplicates report. In Claude Managed Agents (beta), such a duplicate runs on the coordinator's model, follows its system prompt and has its tools, but it cannot pass work on to further subagents. Each sub-task handed over should be self-contained. The roster entry that makes this possible, placed in the agent's `multiagent` block, is `{"type": "self"}`.